**Q: Claude Code hooks for session shutdown, context compaction, notifications. Which events?**

There is one event for each, as described in the hook-development skill of Anthropic's plugin-dev toolkit. Hooks are automation scripts that execute in response to Claude Code events.

- **SessionEnd** runs when the session ends. Use it for cleanup, logging, and state preservation.
- **PreCompact** runs before context compaction. Use it to add critical information that should be preserved.
- **Notification** runs when Claude sends notifications. Use it to react to user notifications.

So saving state at shutdown belongs in SessionEnd, keeping important details through a compaction belongs in PreCompact, and responding to a notification belongs in Notification.